The Finance plugin for Claude includes eight skills, shown under "What's included" in its marketplace listing. They are `audit-support`, `close-management`, `financial-statements`, `journal-entry`, `journal-entry-prep`, `reconciliation`, `sox-testing` and `variance-analysis`. Two of the eight prepare journal entries, and two, `audit-support` and `sox-testing`, deal with SOX (Sarbanes-Oxley) 404 work.